**Am I remembering correctly that Claude's web search started in the US and reached Brazil and Japan about a month later?**

That matches Anthropic's account. Web search launched in the United States in March 2025, and the April 15, 2025 post announcing Research said it was now available in Brazil and Japan as well. For paid plans in those regions, web search was enabled automatically. Organizations had an extra step: Claude for Work administrators had to enable web search for their organization in settings.